# Decision guide: which Zoom OAuth errors go to Zoom

Some Zoom OAuth failures need outside help. This guide sorts several of them according to `oauth-errors.md`, the error reference in the Zoom plugin, a partner-built Claude plugin in the anthropics/knowledge-work-plugins repository.

**Is the code 4700?** Read the message before deciding.
- "Token cannot be empty." calls for a check on your side: confirm that the header contains the token and that its value is right.
- An empty message has a cause that depends on the API. Look up the tracking ID in the logs for more detail, and contact Zoom.
- An exception message marks the catch-all for unexpected errors. Report the error code to Zoom.

**Has something been disabled?** Error 4717, "The app has been disabled", is resolved by asking Zoom support to enable the app. Error 4738, "The token is disabled by admin.", means an admin turned off pre-approval for the related app for users under an account, and the guidance is again to contact Zoom.

**Did creating the authorization code fail?** Error 4732, "Creating authorization code error.", may mean that the lookup service is down. ELK logs usually show a `/lookup/v1/indexes POST 5005` Internal Server error. Two routes are open: ask your DNS lookup service provider to verify the server status, or contact Zoom.

**Is the refresh token missing or overused?** Error 4737, "Can not find the authentication for the access token.", means the DynamoDB table has no entry for the refresh token. Contact Zoom and request to reauthorize the app. Error 4740, "The token ID is out of the token tolerance range.", means the refresh token went past its maximum number of uses, and Zoom helps reconfigure the tolerance range. It occurs with version 7 tokens, since version 8 and later have no tolerance mechanism.